An attorney reviewing a termination plan needs to know which citations to check first, and the ones marked `verify` carry the higher fabrication risk. `[web search — verify]` marks a web result and `[model knowledge — verify]` marks recall from training data, while `[user provided]` identifies what the user supplied and `[Westlaw]`, `[CourtListener]` or an MCP tool name identifies retrieval from a legal research connector. Tagging every citation this way, and never stripping or collapsing a tag, is an instruction to Claude in the `termination-review` skill of the employment-legal plugin in Anthropic's claude-for-legal repository.